**Why file transfers with Claude can stop for about a day**

File transfers on a connector can stop for roughly a day, including for accounts that never saw a failure, after a single server instance returns the wrong kind of error. The period runs from the last error. Two responses don't affect other accounts: a `401` when a token is missing or expired, and `-32022` for an account without MCP revision 2026-07-28. Anything else, `-32601` for example, can make Claude stop using the experimental `io.modelcontextprotocol/files` extension with your MCP server. The responses to check, on every instance, are those to `server/discover`.